Code that checks a customer's Enterprise Frontier Safeguards (EFS) approval may find no status to read at all, neither `pending`, `active` nor `rejected`. A Java program sees this as `Optional.empty()`, a Ruby program as `nil`, and Python or Rust code as `None`; the general form is `null`. Such a user profile needs troubleshooting as a customer with no status. The field holding the empty value is `programs.efs`, known as `Programs.Efs` in C# and Go.